Not every record dated outside the shared date range of two exports counts as a window problem. Activity records do: when their date falls outside the intersection of the two coverage windows, they go into one class only. Open commitments and reference history do not, since they are windowed differently, as set out in `join-keys.md` under "Date windows by entity". This distinction, applied after comparing coverage windows ahead of the join, is how the data-consolidate skill of the Claude for Manufacturing plugin detects its Class 7, the date-window mismatch.